So that MCP tasks do not hold resources indefinitely, a receiver that executes them SHOULD cap how long results are retained by setting a maximum `keepAlive`, and SHOULD cap how many tasks a single requestor has running concurrently. Both caps should be published in the receiver's documentation. Prompt removal of expired tasks is also recommended, as are monitoring and alerts on resource usage. Together these make up the resource management guidance of SEP-1686, the Model Context Protocol Tasks proposal (created 2025-10-20), a historical record of the experimental feature in the `2025-11-25` specification.